A cosmetics brand's analyst asks for every Claude conversation held in Google Docs during the third quarter of 2026. The developer filters on the Google Docs label and gets only a handful, though the copywriters used the add-in daily.

The label is `product_surface` on local sessions from the Compliance API for Claude Enterprise. The API started recording the Google values (`office_agents/google_docs`, `office_agents/google_sheets`, `office_agents/google_slides`) on October 5, 2026. A Google add-in session whose most recent activity occurred on or before that date can show plain `office_agents`. If the user works in that session again, it switches to the matching Google value, which accounts for the handful.

The remaining conversations can sit under plain `office_agents`, which also covers Claude for Microsoft 365 sessions with no recorded app. The response cannot separate them, so the developer should report that group as unattributed.